A Safety Case file on arrival, in Enterprise Frontier Safeguards (beta), has the shape below. It is Anthropic's request that your team investigate the messages listed in `transcripts`. While `status.type` is `open`, there is no `status.reason` key, which appears only in a closed file. Later values of `schema_version` can add fields.

```json
{
  "schema_version": 1,
  "id": "rvc_01Hq3Zt8KpWv5NcR2yLbXs7D",
  "status": { "type": "open" },
  "created_at": "2026-11-23T18:42:07Z",
  "updated_at": "2026-11-23T18:42:07Z",
  "workspace_id": "wrkspc_01AbCdEfGhJkLmNpQrStUvWx",
  "policy_categories": ["cyber"],
  "enforcement_action": null,
  "transcripts": [
    {
      "item_id": "msg_01XFDUDYJgAACzvnptvVoYEL",
      "object_key": "transcripts/flagged/4da8b33b-8235-3151-ffb5-1e5cc2230505/MESSAGE_SOURCE_PUBLIC_API_SAMPLING_CALL-msg_01XFDUDYJgAACzvnptvVoYEL.json"
    }
  ],
  "derived_data_object_keys": []
}
```